**Q: My system prompt is the first text the model reads on a Claude API request, right? Even with tools attached?**

Not when the request includes the `tools` parameter. In that case the Claude API assembles a special tool use system prompt, and your text is one component of it. The constructed prompt begins with this line:

```text
In this environment you have access to a set of tools you can use to answer the user's question.
```

After that opening come the formatting instructions, then the tool definitions in JSON Schema, then your own system prompt, and last the tool configuration. Your instructions therefore appear after the tool definitions. The API does this assembly itself, with the aim of instructing the model to use the tools and supplying the context they need to operate properly.